**Decision guide: does the Chronograph MCP server fit your work in Claude?**

Three questions help a reader judge the Chronograph connector against what its Claude marketplace listing states. In that listing, "connector" and "MCP server" both refer to the offering that lets users work with their Chronograph data directly in Claude, and "tools" are the named functions it provides.

**Do you have Chronograph data and a private investment workflow?** The listing says the connector was designed for private investment workflows and that it gives programmatic access to portfolio analytics and reporting data. Its stated purpose is interaction with your own Chronograph data from inside Claude.

**Is your task among the stated capabilities?** The listing says users can query portfolio data, analyze investments, search for entities, retrieve performance metrics and access Chronograph's help documentation. A need outside those five is not something the description promises.

**Does one of the seven tool names point to your need?** The listing does not pair tools with capabilities, so the grouping below rests on the wording of the names alone.

| Subject in the tool name | Tool |
|---|---|
| Help center documentation | `query-help-center-documentation` |
| A help center article | `get-help-center-article` |
| Entities | `entity-search` |
| Queries | `run-query` |
| Investment metrics | `investment-metrics` |
| Exposures | `top-exposures` |
| Commitments | `commitment-history` |

Someone who wants to look up an entity, for example, finds both a stated capability (searching for entities) and a similarly named tool (`entity-search`). A person looking for Chronograph's help documentation finds two tools with "help-center" in their names.

If the answers line up, the marketplace page offers an "Add to Claude" link.